# Decision guide: which environment-dependent changes apply when adopting Claude Fable 5.2?

Several steps in moving from Claude Opus 5 to Claude Fable 5.2 (`claude-fable-5-2`) depend on your organization's setup or on where requests run.

**Does your organization have a Legacy ZDR arrangement?**
Legacy ZDR is legacy zero data retention. If you have it, handle it first: turn on 30-day retention for the workspace, or confirm eligibility with your Anthropic account team. On the Claude API, a Claude Fable 5.2 request from an organization or workspace without 30-day retention returns a 400 `invalid_request_error`.

**Does it use customer-managed encryption keys (CMEK)?**
- With CMEK, structured outputs work on Claude Opus 5 but not on Claude Fable 5.2, which rules out both strict tool use and JSON outputs. Take `strict: true` and `output_config.format` out of the requests you move, and validate the output yourself.
- Without CMEK, `strict: true` tools with `tool_choice` `auto` and an explicit instruction, or JSON outputs, replace forced tool choice.

**Do you use computer use through `computer_20251124`?**
- Amazon Bedrock is the exception to the rejection of this tool.
- On any other platform, Claude Fable 5.2 returns a 400 error for it. Move to `computer_toolset_20260801` and adapt the agent loop to the toolset.

**Do you set `speed: "fast"` for fast mode?**
- In Claude Managed Agents, remove the setting.
- In Messages API requests on the Claude API, Claude Fable 5.2 supports it without the `fast-mode-2026-02-01` beta header. Sending the header still works.
- In general, keep the setting only when fast mode availability lists the model you move to.